Suppose a Claude API request has three tools and one must keep buffered, validated input. Giving that tool `eager_input_streaming: false` holds it on buffered streaming regardless of the request-wide beta switch, while tools that leave the field unset follow the switch and stream unbuffered (fine-grained tool streaming). That switch, which the per-tool field replaces, is the `fine-grained-tool-streaming-2025-05-14` beta header.